To learn how organizations deploy AI agents and where they see opportunity, Anthropic partnered with the research firm Material and surveyed more than 500 technical leaders from different industries and companies of different sizes. The results became the 2026 State of AI Agents Report. Anthropic summarized that report on December 9, 2025, in an article titled "How enterprises are building AI agents in 2026."